**Q: If a platform flags one of my client's funds, the prep doc will tell me to trim or swap it, right?**

It won't. The `/pre-meeting` skill in Anthropic's Claude for Financial Advisors plugin words a platform's flag, such as fund health or a risk flag, or a fund idea, as something to discuss. It is never phrased as a move on the holding, meaning review, swap, trim or sell. The item is marked † wherever it appears in the agenda, the talking points or the action items, and one line sits under that part of the doc:

*† flagged by [platform] for discussion; not a recommendation*